**Q: A colleague who has since left wrote a script that calls a Claude for Government admin URL I can't find documented anywhere. It has stopped working. Did something change, and who do I ask?**

Something did change, and it may be the cause. Claude for Government release 2026.11.19.1 removed a few undocumented admin routes and marked the removal as a breaking change. The Admin Console and the documented APIs kept working as before, so a script that uses only documented APIs wasn't affected by it. If your script calls an undocumented route and has stopped working, contact your Anthropic representative. It helps to find the exact address that the script calls before you get in touch.